**Q: What happens to my MCP server logins when I log out of Claude Code?**

Since Claude Code 2.1.347, `/logout` and `claude auth logout` ask MCP servers to revoke recently used logins where possible. Revocation does not always succeed, so the same release added a warning to both commands that names the MCP server logins that could not be revoked.

```bash
claude auth logout
```

One side effect matters if you work on several machines: some servers also sign you out on your other computers. Read the warning after logging out to see which logins were not revoked.